**Q: When Anthropic's competitive-brief skill lists "pricing structure" as a reason for losing deals, that just means the other vendor undercut us, right?**

Not necessarily. The competitive-brief skill in Anthropic's product-management plugin describes the pricing structure pattern as "Not always cheaper". Sometimes a different pricing model simply fits the buyer better. Its example is per-seat vs usage-based pricing, meaning a charge for each user as opposed to a charge for how much the product is used. A deal can therefore go to a competitor because of how it charges, even when its price is not lower. Pricing structure is one of six common win/loss patterns that the skill names.